A research lab's agent has kept one conversation going for months, and Dmitri notices that reopening it takes longer every week. Browsing the bucket, he finds a huge number of small files in a single folder.

The lab uses the S3 reference adapter (`s3_session_store.py`) for the `SessionStore` transcript protocol in the Claude Agent SDK for Python. It stores each transcript as JSONL part files:

```
s3://{bucket}/{prefix}{project_key}/{session_id}/part-{epochMs13}-{rand6}.jsonl
```

Every `append()` call writes a new part. To rebuild the transcript, `load()` lists the parts, sorts them and concatenates them. Beyond 1000 part files in a session, `load()` still paginates correctly, so the result is right, but latency grows linearly. Dmitri should consider periodic compaction for such sessions, keeping in mind that the adapter is reference code and not maintained for production.